`bedrock-runtime`, one of the two ways to reach Claude on Amazon Bedrock, supports Resumable Messages only through the InvokeModel API. Resumable Messages is the feature that continues a stopped turn by sending back a resumption token from an earlier response. InvokeModel calls qualify whether they stream or not, while Converse API calls don't qualify in any form. On Amazon Bedrock the feature has beta status, and AWS GovCloud doesn't offer it.